**My custom tool returns a link. With async tools on in Managed Agents, does `web_fetch` accept it straight away?**

It takes two more steps. In a Claude Managed Agents (beta) session with async tools, custom tools are called from scripts instead of directly, so the usual acceptance of URLs in a directly called custom tool's result doesn't apply. Claude must first read that the script has ended, and then write out the whole URL in a message or in a later script. After that, the URL can count as one `web_fetch` may open, unless the tool result is marked `is_error: true`. Be aware that this also holds when the custom tool merely echoes input a script constructed, so keep `allowed_domains` set on `web_fetch`.